# Worked example: opening an SSH link from a colleague

Priya, who uses Claude Desktop v2.110.0 or later as SSH links require, receives this message during an incident:

```text
claude://code/new?ssh_host=build.example.com&ssh_port=2222&ssh_folder=/srv/payments&q=Investigate%20the%20failed%20deploy
```

The link opens Desktop's page for starting a new session on an SSH host, where Claude Code runs on the remote machine. Its parts decode as follows:

* `ssh_host` is `build.example.com`, the machine to connect to.
* `ssh_port` is 2222. This parameter is optional, and any port number from 1 to 65535 is valid.
* `ssh_folder` is `/srv/payments`, a folder on that machine.
* `q` is the URL-encoded prompt "Investigate the failed deploy".

Since anyone could have written the link, Priya makes two rounds of checks.

**Before confirming.** Desktop asks for confirmation before it selects the connection. At this point Priya checks the host and the folder: `build.example.com` is the team's build machine, and `/srv/payments` is the project that failed to deploy. Both match what the colleague described, so Priya confirms.

**Before sending.** The prompt box now holds "Investigate the failed deploy", which Desktop filled in and did not send. Priya reads the prompt to make sure it asks for what is wanted, then checks that the selected environment is the intended one. With the prompt and the environment verified, Priya sends the message.